A parser may reject a skill whose frontmatter carries an unexpected field, so skills built for Anthropic's Small Business plugin stay within `name`, `description`, `allowed-tools`, `license`, `metadata`, `compatibility` and `version`. Two of these have format rules. The `name` must be identical to the skill's folder name, in lowercase with hyphens and no underscores. The `description` is a single third-person paragraph that says what the skill does first and when to trigger it second. Both rules and the safe-field list appear in `skill_authoring.md`, the authoring reference of the plugin's build-agent skill.